**What an accepted session update does at the budget**

A session update is the operation that continues a Claude Managed Agents (beta) session paused at its budget, the hard spend cap set at creation. The update either changes the cap or removes it. As soon as the platform accepts it, the work that the budget paused starts again, and the client has nothing more to send. One exception applies: a workflow run paused by an interrupt stays paused. Removal is also irreversible for that session.